A review of creative in Google Display & Video 360 (DV360) can take in five items: creative formatting, preview, landing destinations, creative approval and inventory compatibility. The Claude marketplace plugin Display & Video 360 Skills - Automations.app includes a skill listed as reviewing those five. Its name in the listing is `dv360-creative-qa`.